Claude Slides is Claude's dedicated way to create presentations, available on paid plans (on Team and Enterprise, the admin must have it turned on). A user shares the notes, report or conversation they already have, and Claude outlines, writes and lays out every slide. The deck is an artifact, an output that opens beside the conversation. From there the user can edit any slide directly on desktop or web, add their own images, present without leaving Claude, or export the deck to PowerPoint or PDF.